Claude Mythos Preview is a deprecated model whose retirement date is listed as TBA, meaning that it has yet to be announced. It has no alias and is identified only as `claude-mythos-preview`. The status covers the Claude API, Claude Platform on AWS, Claude Models on Google Cloud (Anthropic managed) and Microsoft Foundry, while Amazon Bedrock and Claude Models on Google Cloud (Google managed) set their own schedules. Its successor is `claude-mythos-5-2`, for verified organizations only.